Running one extra background program per machine is unwelcome to the author of a chess-coaching backend, who would rather have the application ask Idira for its identity token directly and hold it in memory.

That preference points to a token provider. With Idira Secure Workload Access (SWA) and Claude Workload Identity Federation, the file-based setup has spiffe-helper write the JWT-SVID (the short-lived token carrying the workload's SPIFFE ID) to a file that the Anthropic SDK reads. A token provider takes the place of that file: it is a function passed to the SDK that fetches the JWT-SVID from the SWA Agent.

Two limits apply. The approach needs a third-party SPIFFE library and isn't available in every language. The federation rule must also match the workload's own SPIFFE ID, which can differ from the one spiffe-helper would receive.